Sizing PostgreSQL connections for self-hosted Claude Managed Agents starts with a per-server number. The connection pool of a single server on `store.backend: postgres` opens up to 24 database connections by default. You can pick a different limit, but not one below 4. The number is held in `store.pool_max_conns` in the settings file, and `CMA_STORE__POOL_MAX_CONNS` overrides it from the environment.